One malformed model file brought a 3D-printing service's worker machine to a crawl. Claude had requested a mesh-repair script from the shell, and the script swallowed memory and filled the disk with temporary files.

The service uses the Claude API's bash tool (`bash_20250124`), in which Claude only names the command and the application runs it in a bash process that the application owns. Protecting the machine is therefore the application's job. The control that fits is a set of resource limits on the shell process, covering three things: CPU, memory and disk. `ulimit` is one way to set them.

These limits are an addition to isolation, not a replacement for it. The session should still run in a container or a virtual machine as the least-privileged user that can do the work, with every command treated as untrusted input.